**Q: We're on Claude's legacy memory. How does it actually build up what it knows, and will things from my project chats leak into regular ones?**

In the legacy memory experience, still used by a small number of Team and Enterprise organizations, Claude automatically summarizes your conversations and creates a synthesis of key insights across your chat history. That memory summary is updated every 24 hours and provides context for every new standalone conversation.

Chats in projects aren't included in that synthesis. Each project has its own separate memory space and a dedicated project summary, so a project's context stays apart from other projects and from non-project chats.